**Q: I have four old support tickets with the replies I actually sent. How would launch-your-agent use them, and is four enough?**

Four is enough. In Q2b (evidence) of the launch-your-agent interview, 2–5 real past cases with known-good results form a "golden set". One case becomes the kickoff input for v0 on Claude Managed Agents, and the others are held back. Once the rubric passes on case 1, the held-back cases run as additional sessions and are compared with what you actually did.

The skill doesn't gate v0 on a big eval set; one real case to build against plus 2–4 held back counts as plenty. Its build sheet records where the cases live, which session IDs were eval runs, and the verdict per case.